To receive the video of people entering a session, a Zoom Video SDK for Linux bot subscribes to each newcomer's video pipe. The video-sdk/linux skill in the Zoom plugin does this with a loop: `GetCount()` gives the size of the `IVideoSDKVector<IZoomVideoSDKUser*>* userList`, `GetItem(i)` returns a user, and `GetVideoPipe()->subscribe` is called with `ZoomVideoSDKResolution_720P` and `videoDelegate`. The list arrives, alongside an `IZoomVideoSDKUserHelper*`, as an argument of the delegate callback `onUserJoin`.

```cpp
int count = userList->GetCount();
for (int i = 0; i < count; i++) {
    IZoomVideoSDKUser* user = userList->GetItem(i);
    user->GetVideoPipe()->subscribe(ZoomVideoSDKResolution_720P, videoDelegate);
}
```